During testing, Arjun clicks his project-tracker app on the Artifacts page in Claude and gets a permission prompt before anything renders. His onboarding notes had promised users that the welcome screen would appear right away.

This is expected behavior for an MCP App opened from an entry point, the mark on a remote connector's tool that lets people launch the app without asking Claude. Claude can ask the user for approval before the view, the rendered instance of the app's UI, opens. Whether it asks can depend on the tool's permission, such as **Needs approval**, and on the conversation's permission setting.

Arjun shouldn't count on the view being the first thing a user sees. He rewrites the notes to say that an approval request may come before the tracker appears.